**Q: Who uploaded a given plugin build, and what did they say changed? Is that recorded per upload in the Claude Enterprise Plugins API, or only on the plugin?**

It is recorded per upload. Each upload produces a plugin version, an immutable snapshot of the plugin's files from that one upload. The version object has `created_by`, which identifies who uploaded it, and `release_notes`, the text supplied with the upload. The same notes appear in the version history in claude.ai.

The version also has its own `display_name`, `description`, `manifest_version`, `content_scan`, `components` and `reach`. On the plugin object, those six fields describe the version that members are being served. On a version object, they describe that particular snapshot. Because the snapshot is immutable, its files stay exactly as they were uploaded.